**Handover note for the new owner of the eval loop**

You are inheriting our `/claude-api hillclimb` setup, which makes one change to the Claude-powered app per round and re-runs the fixed eval. Here is where you come in.

You will be asked for approval in two different situations. The first depends on `approve_each_round`. While it is set, each round shows you its diff and a one-line rationale and waits for a yes before running. Saying no is fine: the round counts as reverted and your reason is recorded in `change.md`. The second concerns the paths listed in `_state.json.harness_paths`. If a patch touches one of them, the next run stops for `--approve-harness`, so that round cannot go unattended until you have seen the diff and agreed.

Expect changes to be trimmed before they are applied. Every round includes a de-fluff pass that cuts platitudes, repeats of default behavior and lines like "think step by step" or "be careful" that give nothing to act on. It runs each time because such sentences creep in singly and each one sounds plausible.

To catch up on history, open a round's folder, `vN/` for round N. It holds `change.patch`, the diff that allows a clean revert, and a full snapshot of the edited artifact, for example `vN/skill.md` or the system prompt. The snapshot lets you read round 5 without replaying patches 1 to 4. If the report was built with the full viewer, click a variant row in Summary and the diff drawer renders that round's patch.